**Troubleshooting: things left in the cluster while removing a Claude Enterprise MCP tunnel**

These entries cover Kubernetes installs (Helm, Argo CD, `kubectl apply`) named `mcp-tunnel`.

**The wait for gateway pods times out.** The stop step scales `deployment/mcp-tunnel` to `--replicas=0` and then runs this:

```bash
kubectl -n mcp-tunnel wait --for=delete pod --timeout=330s \
  -l app.kubernetes.io/instance=mcp-tunnel,app.kubernetes.io/component=gateway &&
  helm uninstall mcp-tunnel -n mcp-tunnel
```

After a timeout, inspect `kubectl -n mcp-tunnel get pods` for a stuck pod, and rerun the commands only after that check. Argo CD and `kubectl apply` installs omit the `&&` and the uninstall.

**A Secret is still listed after deletion.** The sample command, `kubectl -n mcp-tunnel delete secret mcp-tunnel tunnel-connect`, names only two Secrets. An install may also have `tunnel-setup`, `tunnel-ca` or `tunnel-tls`, and replacing a connect token or your own certificate authority changes the Secret's name. List what exists with `kubectl -n mcp-tunnel get secrets` and name each of the install's Secrets in the delete command.

**Renewal pods appear in the final check.** The output of `kubectl -n mcp-tunnel get pods,secrets` should contain nothing from the install. The one allowed exception is renewal pods that stay on Argo CD.

**A failed setup Job or its pods remain.** Clear the Job and its related objects:

```bash
kubectl delete job,sa,role,rolebinding,netpol -n mcp-tunnel \
  --field-selector metadata.name=mcp-tunnel-setup
```

**An object stays on Argo CD.** Take the `argocd.argoproj.io/hook-finalizer` finalizer off the object. `kubectl edit` is one way to do it.